# Questions and Answers on Anthropic's Product Management Plugin

**How many kinds of tools does the plugin connect to?**
The product-management plugin in Anthropic's knowledge-work-plugins repository includes MCP connections, meaning links between Claude and outside tools, in seven categories. Its README lists them as chat, project tracker, knowledge base, design, product analytics, user feedback and meeting transcription.

**Which connection holds existing specs and research?**
Notion does. It serves as the plugin's knowledge base connection and is listed for existing specs, research and meeting notes.

**Is a design tool included?**
Yes. The Figma connection is there for design context and handoff.

**Where do support tickets and feature requests come from?**
Those fall under user feedback, where the included connection is Intercom. It also covers user conversations.

**What is Fireflies for?**
Fireflies is the meeting transcription connection, and it supplies meeting notes and discussion context.

**What does the README show for competitor analysis?**
It gives an example workflow for the `/competitive-brief` slash command. The example opens with Claude asking, "Which competitor(s) or feature area do you want to analyze?" The user asks to compare their onboarding flow with those of two competitors. Claude is then shown researching the competitors' onboarding approaches and generating a brief.

**What does that example brief contain?**
Three elements are named: a feature comparison, strengths/weaknesses and strategic implications.